**Q: I opened Claude Code this morning and it says "Your organization has disabled API key authentication." The same key worked yesterday. Did it expire or something?**

The cause sits on the organization's side. An admin of your Console organization has switched off API key authentication, and the API now refuses the key that Claude Code sends with its requests. You only see this wording on Claude Code v2.1.169 or later, because the message requires that version. The text after the `·` in the message is a recovery hint, and following it moves you from the key over to your claude.ai account.